Talking Points & Anticipated Questions, section 7 of the Claude for Financial Advisors pre-meeting template, includes plain-English talking points and likely client questions, each paired with a suggested honest framing. It also carries firm insights or trends if available: firm-wide trending topics, sentiment and referral opportunities, kept separate from the household's own "what changed". Personal and relationship talking points are not repeated here, because they belong in Relationship Signals, section 2 of the same document.